**Q: I'm reading through the Claude for Manufacturing plugin and wondering why it needs a whole file, `secret-config.md`, just about storing rates. What problem did it fix?**

It gave an existing rule a working mechanism. Before the file existed, the phrase about keeping sensitive values on the secret side of config appeared in three skills, `onboarding`, `quote-build` and `daily-production-report`, with nothing behind it. A rate could never actually be stored.

That gap would have broken quoting. The `quote-build` skill blocks any line that a missing rate feeds, so every quote would have blocked on labor and burden (overhead). The file spells out what the storage rule means in a running plugin, so that no skill has to invent its own version.